The **Connect storage** dialog provides a file worth keeping if your own tooling creates the IAM roles for a customer-owned Amazon S3 bucket in Enterprise Frontier Safeguards (EFS, in beta). If something later removes Anthropic's access, that file holds the trust policies and permissions you need. Create the roles again with those settings and with the same names as before. If you didn't keep the file, contact your Anthropic account team.